**How to handle the anchor text and the visual scaffold in an ELA lesson**

These steps follow the English language arts (ELA) guidance of `k12-lesson-plan-creation`, the lesson-building skill included with Claude for Teachers. They concern two things students have in front of them: the anchor text the lesson is built on, and a visual scaffold.

1. **Check whether the teacher named a text.** If no text was specified, the skill tells Claude to choose one appropriate to the grade and standard. The choice can come from training knowledge or from the lesson-materials call of the Learning Commons Knowledge Graph, a Claude connector. Claude marks its own pick in Section 1 as [suggested].

2. **Write the Materials line.** This line says where the anchor text comes from, so the teacher can get it to students. Public-domain text ships with the package. Copyrighted text is cited by title, author, date and source, and the teacher supplies the copies; Claude says so in chat as well.

3. **Decide on a URL.** A link goes in only after Claude has confirmed that it resolves. Without that confirmation the citation stands on its own. The skill's example reads: *"Ain't I a Woman?" — Sojourner Truth, 1851 — public domain, ships on the student page; full text: https://www.nps.gov/articles/sojourner-truth.htm (confirmed).*

4. **Add a visual scaffold.** Every ELA lesson needs at least one that appears concretely on the student page, either a `fill_table` organizer or an annotation key. It is registered in `shared` and pulled via `from_shared`, which puts the same scaffold in the lesson plan with the teacher-facing rationale beside it.

5. **Check the clock.** The overall time and the time for each section must both be realistic, and the lesson should not be overloaded.